A tutoring app holds an earlier Claude Opus 5.6 reply, reasoning included, and wants the size of the next request. It rebuilds that reply as two blocks, one of type `thinking` (with `thinking` and `signature` fields) and one of type `text`, then calls the Python SDK's `client.messages.count_tokens` with adaptive thinking set. The four variables below hold the app's stored strings:

```python
import anthropic

client = anthropic.Anthropic()

earlier_reply = [
    {"type": "thinking", "thinking": saved_thinking, "signature": saved_signature},
    {"type": "text", "text": saved_answer},
]

response = client.messages.count_tokens(
    model="claude-opus-5-6",
    thinking={"type": "adaptive"},
    messages=[
        {"role": "user", "content": first_question},
        {"role": "assistant", "content": earlier_reply},
        {"role": "user", "content": "Can you write a formal proof?"},
    ],
)
print(response.json())
```

The output has the form `{ "input_tokens": 88 }`, with the number depending on the conversation.